**I heard Amazon Bedrock supports mid-conversation system messages for Claude, so I assumed my Converse code could send them. Was I wrong?**

Yes, for Converse. Mid-conversation system messages (system messages inserted partway through a conversation) are GA on Amazon Bedrock as a platform, but Bedrock's Converse API takes none of them, whichever Claude model you call.

Bedrock's InvokeModel API does accept them, on a shorter model list than other platforms offer. It excludes ARN-versioned models and the older Claude Mythos models. If you move that call from Converse to InvokeModel, check that your model falls in neither group. Claude Sonnet 5 is ruled out too, because it lacks the feature on every platform.